A computational biologist suspects that her proposal leans on things she has taken for granted, but she cannot see what they are. The Risk Assessment and Assumption Analysis skill in Anthropic's Bio-Research plugin tells Claude to draw them out in Phase 2 with six questions:

1. What must be true about the biology for this to work?
2. What must the technology be able to do?
3. What assumptions are built into the experimental design?
4. Can the analysis deliver what's needed?
5. If everything works, can the findings be validated?
6. Will the findings be interpretable and meaningful?

These questions serve the phase's aim of listing every assumption from a project's inception through its conclusion. Her answers become the assumptions that are scored for risk and time to test in Phase 3.